An Etsy seller who offers one product in several sizes, colours or styles may want a separate price and stock for every combination, and may also want buyers to type text, pick from a dropdown or upload a photo. Etsy calls the first group variations and the second personalization. The Claude marketplace lists a plugin that sets up both and shows the seller the complete grid ahead of any change to the listing. Its name is Variations & Personalization for Etsy.